**Converting a string `system` prompt so it survives compaction in cache (Python)**

*Q: My Python call uses `claude-opus-5-6` with automatic compaction, and I can't see where `cache_control` attaches to the system prompt. What should the whole call look like?*

A: Pass `system` as a list holding a text block, and put `cache_control` on that block. Threshold compaction is in beta, so the call goes through `client.beta.messages.create` with the `compact-2026-01-12` beta, and the `compact_20260112` edit switches it on:

```python
client = anthropic.Anthropic()
messages = [{"role": "user", "content": "Help me build a website"}]
response = client.beta.messages.create(
    betas=["compact-2026-01-12"],
    model="claude-opus-5-6",
    max_tokens=16000,
    system=[
        {
            "type": "text",
            "text": "You are a helpful coding assistant...",
            "cache_control": {"type": "ephemeral"},
        }
    ],
    messages=messages,
    context_management={"edits": [{"type": "compact_20260112"}]},
)
```

With this shape the system prompt is cached apart from the conversation, so it stays cached when older turns are summarized.